# Briefing: The Toolchain Behind Claude Code Base Action

Claude Code Base Action is a GitHub Action for running Claude Code in GitHub Actions workflows. Its contributing guide, kept at `base-action/CONTRIBUTING.md` in the anthropics/claude-code-action GitHub repository, names four prerequisites: the Bun runtime, Docker, act and an Anthropic API key. Docker serves to run GitHub Actions locally, and the key is for testing. The project's test script installs act, which comes from nektos/act, automatically.

All four development scripts run through Bun:

- `bun test` runs all tests.
- `bun run typecheck` type checks the code.
- `bun run format` formats code with Prettier.
- `bun run format:check` checks code formatting.

Three of these four appear in the pull request process, which has six stages. A contributor branches from `main`, with a command such as `git checkout -b feature/your-feature-name`, and commits the changes under a message like "feat: add new feature". The third stage runs `bun test`, `bun run typecheck` and `bun run format:check`; `bun run format` is not among the commands listed there. Pushing the branch and creating the pull request come next, followed by making sure that all CI checks pass. A review request to the maintainers is the final stage.

For debugging, the guide offers three techniques. During development, `console.log` is the suggested aid. Runtime issues call for a look at the GitHub Actions logs. Verbose output comes from running act with its `-v` flag, in a command that also supplies the API key as a secret:

```bash
act push -v --secret ANTHROPIC_API_KEY="$ANTHROPIC_API_KEY"
```